An analyst at a bicycle retailer starts a multi-agent price survey from her terminal and sees nothing until it ends. She would like a running log of who was started, who got which task and who replied, plus the finished answer.

Managed Agents (beta `managed-agents-2026-04-01`) exposes this on the session event stream. With the Python SDK she opens the stream and matches on `ev.type`. A `session.thread_created` event carries `agent_name` and `session_thread_id` for a newly spawned worker. `agent.thread_message_sent` names the recipient in `to_agent_name`, and `agent.thread_message_received` names the reporter in `from_agent_name`. The latest non-empty `agent.message` text is kept as the final answer, and `session.status_idle` ends the loop. Here `client` is `anthropic.Anthropic()` and `session` is the orchestrator's session, which has already been sent the question.

```python
BETAS = ["managed-agents-2026-04-01"]

def text_of(content):
    return "".join(b.text for b in content or [] if b.type == "text")

final_answer = ""
with client.beta.sessions.events.stream(session.id, betas=BETAS) as stream:
    for ev in stream:
        match ev.type:
            case "agent.message":
                if text := text_of(ev.content).strip():
                    final_answer = text
            case "session.thread_created":
                print(f"[spawn] {ev.agent_name} ({ev.session_thread_id})")
            case "agent.thread_message_sent":
                print(f"[delegate -> {ev.to_agent_name}] {text_of(ev.content)}")
            case "agent.thread_message_received":
                print(f"[report <- {ev.from_agent_name}] {text_of(ev.content)}")
            case "session.status_idle":
                break
print(final_answer)
```